`violation`, as the top-level `determination` of a response file, confirms a problem in a Safety Case, the set of messages that Anthropic asks you to investigate in Enterprise Frontier Safeguards (beta). It requires one to four confirmed categories in `policy_categories`, none listed twice. Take the values from the case's own `policy_categories`, or use `other` when none fits. Each one must be a value that a Safety Case can hold. The relevant fields look like this:

```json
"determination": "violation",
"policy_categories": ["cyber"]
```